**Fast mode: four details to read first**

Fast mode (the `speed` field on a Claude API request) sells faster output from the same model. Whether it suits an application turns on details to be read from the current Fast Mode documentation before it is proposed or adopted:

- what it speeds up
- how it is rate-limited
- what its price multiplier applies to
- what it can't be combined with

Whether fast and standard speed share cached prefixes is worth reading at the same time, since it affects how a 429 fallback performs.